**When an MCP 401 response gives no metadata URL**

Some MCP servers reject an unauthenticated request with a 401 that contains no `resource_metadata` parameter in `WWW-Authenticate`. The client still needs the protected resource metadata, because that document names the authorization server. Version 2026-07-28 of the Model Context Protocol (MCP) specification handles this case by having the client build standard metadata addresses on the MCP server itself and try them in order. This step is the fallback to well-known URI probing, and MCP clients must support it alongside header-based discovery.